**Two Lists of Visual References Compared**

The prompt file `prompts/FRONTEND_AESTHETICS_GUIDE.md`, in Anthropic's archived `riv2025-long-horizon-coding-agent-demo` repository on GitHub, gives Claude two catalogues of visual ideas for generated frontends. They sit in different XML-tagged blocks and are organized in different ways.

The first catalogue belongs to `<use_interesting_themes>`. It lists named design languages under the heading "Reference themes for inspiration", and Claude is told to draw from established design languages and mix them in unexpected ways so that the interface is distinctive.

| Family | Reference themes |
|---|---|
| IDE/Terminal themes | Monokai, Dracula, Tokyo Night, Nord, Everforest |
| Cultural aesthetics | Cyberpunk, Solarpunk, Vaporwave, Dark Academia |
| Design movements | Y2K, Brutalism, Memphis, Swiss International |

The second catalogue belongs to `<use_creative_backgrounds>`. Under the heading "Match patterns to context", it starts from the kind of context and lists the background patterns that suit it.

| Context | Background patterns |
|---|---|
| Retro/Gaming | Animated grids, scan lines, neon glows |
| Tech/Cyber | Circuit patterns, data streams, matrix effects |
| Nature/Organic | Particle effects, flowing shapes |
| Minimal | Subtle gradients, breathing effects |

The two lists answer different questions. The themes list groups thirteen names by where they come from, whether code editors and terminals, cultural aesthetics or design movements, and it leaves the combination open. The backgrounds list pairs each of four contexts with its own effects, so that a Nature/Organic design is directed toward flowing shapes and particles while a Tech/Cyber design is directed toward data streams, circuit patterns and matrix effects.